**No tool result while resuming**

A Claude API turn can pause after Claude has finished writing a call to a client tool. The request that resumes the turn includes the finished call but no answer to it. In field terms, the complete `tool_use` block returns in the trailing `assistant` message and no `tool_result` accompanies it. This rule of Resumable Messages (beta) applies to resuming requests, those sent while `stop_details.resumption` has the type `available`.